In a draft script for a theater's cue-sheet checker, the developer has typed a name he invented, `cue-checker`, where the run should identify its Claude agent. He hopes that the platform will create the agent on the spot. Claude Managed Agents (beta, header `anthropic-beta: managed-agents-2026-04-01`) works the other way round: creating the agent is the required first step, and `POST /v1/sessions` can only point at an agent that already exists.

He should first send the definition to `POST /v1/agents`. The response contains an `id`:

```json
{ "id": "agent_abc123", ... }
```

That returned value, and not the `name` he chose, goes into the body of the session request:

```json
{
  "agent": { "type": "agent", "id": "agent_abc123", "version": 1 },
  "environment_id": "env_abc123",
  "async_tools": { "type": "enabled" }
}
```

His script therefore needs to read the `id` from the first response before it starts a session.